**How does a preserved-thinking migration report end?**

*New to this. My test replay dropped nothing. Did I fail to finish?*

If the test slice replayed thinking on most turns and nothing was dropped, "no changes recommended" is a successful result. Preserved thinking is the Claude API check that ties `thinking` blocks to their earlier conversation on models such as Claude Mythos 5.1.

Near the end, record what was set where for three items: the production setting (`"error"` or `"drop_block"`), the CI replay (one multi-turn capture per traffic class, run with `"error"`), and the alert (on the first `prefix_binding_mismatch` entry per conversation). Close with next steps and approvals needed: a measurement budget, an eval prerequisite, or "no changes recommended".